**`computer_toolset_20260801` on Claude Fable 5.2**

`computer_toolset_20260801` is the computer use toolset that replaces `computer_20251124` for Claude Fable 5.2. Declare it in `tools` with no `name` and no display dimensions, drop the beta header, and update the agent loop for the toolset:

```json
{"tools": [{"type": "computer_toolset_20260801"}]}
```

The earlier tool type returns a 400 error on every platform except Amazon Bedrock. There, Claude Fable 5.2 and Claude Mythos 5.2 still accept it. With Bedrock's InvokeModel API, the request body carries `computer-use-2025-11-24` in its `anthropic_beta` array.